**Opening an MCP-returned image with Bash or Read in Claude Code**

For Bash, Read or another tool to open an image that came from an MCP server, the image needs to exist as a file. As of version 2.1.283 (September 25, 2026), Claude Code wrote such a file whenever an MCP tool returned an image, in addition to returning the image in the result. The release listed this as an improvement to MCP tool results.